# Why there is no single fastest Claude agent

Latency on the Claude API has more than one meaning. Time to first token is how long it takes for any response to appear, and time to last token is how long the whole response takes. Which one matters depends on the shape of the product, because some users notice the silence before anything shows up and others notice when the answer is finished. The wait to optimize is the one users actually feel, known as perceived latency, and improving one of these waits can make the other worse.

An eval in the Claude Cookbook on latency optimization (November 2, 2026) showed this with two products built from the same agent. A chat agent was judged on the whole task and a phone line on its first token. Both ended up on Opus 5.5 at low effort with fast mode, yet their agent loops differed: the chat agent prefetched its first lookup and used bigger result pages, while the phone line's pick used neither. The conclusion was that no configuration is fastest universally.

Two working rules follow.

**Measure quality first.** Some of the quickest settings fail on accuracy. Build an eval from your own tasks, settle on the lowest quality you will accept before looking at results, and rerun the eval after every change. Then test combinations of levers and ship the fastest one that clears the bar.

**Work on the loop before the model.** Removing round trips saves time while leaving the model's reasoning alone, and it usually lowers cost as well. Moving to a smaller model or lowering effort is a different kind of change, because it buys speed with some accuracy.